**`completionExecutor` (Anthropic Java SDK client option)**

`completionExecutor` is a client option that version 3.12.0 of the Anthropic Java SDK added on 2026-11-20. It accepts an executor supplied by the application, and async work runs on that executor. Without it, async requests and the callbacks chained onto their futures use a default dedicated pool of up to 64 threads. An application whose callbacks block should pass its own executor through `completionExecutor` rather than rely on that default pool.